An admin creates an AWS KMS key, adds it in the Claude Console, and then hits a KMS access error on trying to put it on a workspace. The timing has an explanation: Claude Platform on AWS exercises the key at that moment with a single encrypt call and a single decrypt call, which exposes a faulty key policy. That check belongs to the attach step of the setup for customer-managed encryption keys (CMEK).